**Q: Our claude.ai org uses customer-managed encryption keys. What are my options for getting chat history into Claude Desktop on 3P?**

**Sign in to claude.ai** is ruled out: members of an organization with customer-managed encryption keys can't import that way into Claude Desktop on third-party (3P).

The file route may work. Some of these organizations can still export from claude.ai, and if yours is one of them, you can download the export and choose that file in the **Import from Claude** wizard. This depends on your administrator not having set `allowedOrganizationUuids` under `claudeAiImport` in the managed configuration, because that list of permitted organizations turns the file option off. With the list set, neither method gets your claude.ai chats and projects in.